`FoundryBackend.baseUrl()` returns the URL that the Claude API Java SDK sends requests to when it uses the Foundry backend. The value is the base URL you set, or else the URL built from the resource, and in both cases it ends in `/anthropic`. In the Java SDK release that uses API version `2026-10-21` (the major version after v2), this is the method to call, because `getBaseUrl()` is removed from `FoundryBackend`.

```java
// v2
backend.getBaseUrl();

// Release for API version 2026-10-21
backend.baseUrl();
```